Part of a tool call has streamed in, and then an `error` event closes the stream. On Claude Opus 5.6 and Claude Sonnet 5.6 this sequence can mean that the output did not match the schema set through Claude API structured outputs, and that the request was sound. The received output should be discarded and the case processed exactly as the `"schema_enforcement_failed"` stop reason would be. This is how the failure shows up on a message thread once a tool call has begun streaming.